A backend developer who usually writes names like `internal_account_id` needs to build the payload that merges a wallet's daily gas spending into one ledger line.

Each entry passed in `$rules` to the TRES Finance mutation `createSubTransactionRollupRules` uses camelCase keys, never snake_case. The tres-rollup-rules skill of the TRES Finance plugin for Claude Code shows this shape for a rollup rule, a rule that aggregates repetitive sub-transactions per interval:

```json
{
  "name": "ETH outflow gas — wallet-1 (daily)",
  "interval": "DAY",
  "createdBy": "AI",
  "rule": {
    "internalAccountId": 123,
    "assetId": "ethereum_native",
    "platform": "ETHEREUM",
    "balanceFactor": "OUTFLOW",
    "fees": "ONLY",
    "methodIds": ["0x573ade81"]
  }
}
```

The fields `name`, `interval` and `createdBy` sit at the top level. The fields that select sub-transactions go in the nested `rule` object: `internalAccountId` (an integer identifying the wallet), `assetId`, `platform`, `balanceFactor` and `fees`, plus optional filters such as `methodIds`.